The valuation reference of Anthropic's initiating-coverage skill divides CapEx (capital expenditures) in a DCF model into maintenance CapEx, required to maintain current operations and typically 2-4% of revenue, and growth CapEx, required for expansion. Industry benchmarks and company guidance are to be considered. Net working capital (NWC) is modeled as a % of revenue or in days (DSO, DIO, DPO), and an increase in it is a use of cash. The definition given is:

```
NWC = (Accounts Receivable + Inventory) - Accounts Payable
```